# A ticket that didn't need doing: a conversation about S3 cleanup

Priya and Tomas run a Claude Platform workspace with Enterprise Frontier Safeguards (EFS, in beta). Their Amazon S3 bucket receives Sealed Safety Data, which is the prompts, responses, and model reasoning encrypted in Anthropic's format.

**Tomas:** I opened a ticket to write a nightly job that clears out expired Sealed Safety Data.

**Priya:** Close it. With an S3 bucket on Claude Platform, we don't set up any cleanup. Anthropic deletes the objects from our bucket.

**Tomas:** What counts as expired?

**Priya:** Anything past the retention period, which is how long the data stays in the bucket after we send the request. It's up to 28 days.

**Tomas:** So Anthropic trims each piece of data as it ages out?

**Priya:** No, the unit is the whole object. Anthropic deletes an object once everything inside it is past the retention period. If any part of its contents were still within the period, the condition wouldn't be met yet.

**Tomas:** Then I can write in the runbook that the bucket holds no Sealed Safety Data beyond the retention period.

**Priya:** That overstates it. Old versions stay longer, and some objects do too, so the end of the period doesn't empty everything out.

**Tomas:** How about this wording: "On Claude Platform, Anthropic deletes a Sealed Safety Data object from our S3 bucket when all of its contents are past the retention period of up to 28 days. We configure no cleanup. Old versions and some objects remain longer."

**Priya:** That's accurate. Put the platform and the bucket type in the heading as well, because a Google Cloud Storage bucket works differently.